**Trust policy conditions that let Claude Tag agents assume a role**

An AWS trust policy admits Claude Tag agents through federated agent access only when its conditions match Claude's token. Key names need the `identity.anthropic.com/agents:` prefix, and the audience test is `StringEquals` against `sts.amazonaws.com`. For the subject there are two options: `StringLike` on `wimse://identity.anthropic.com/org/<your organization ID>/agent/*`, or `StringEquals` on one agent's complete subject, once you have checked that it starts with your **Subject prefix** (that same pattern without the `*`). Review these conditions, and check that the role wasn't renamed or deleted, when CloudTrail logs `AccessDenied`.